Years ago, an operations manager wrote small programs for fun. When he tried again recently, he spent an evening on setup before anything worked, and he wondered whether others had noticed the same change.

Boris Cherny, Head of Claude Code, addressed it in his keynote at Code w/ Claude London 2026. He suggested that programming got complicated along the way: compilers, typecheckers and build systems each pushed the distance between "I have an idea" and "it runs" a little further out. Cherny had started by writing TI-83 calculator programs in secondary school.

Anthropic's recap of the event, dated May 26, 2026, said that agents are collapsing that distance again, because you describe a problem and the program shows up. It called this the calculator feeling, "except the calculator can write a distributed system."